Viktor, a support-team lead who codes a little, is told his Zoom bot needs an identifier that looks like an email address. He has searched the app's settings and cannot find it.

That identifier is the Bot JID, needed only for the Zoom Chatbot API. The Team Chat setup guide in the Zoom plugin (Anthropic's knowledge-work-plugins repository) notes that it appears only after Chatbot is enabled in the Features tab.

Viktor opens the **Features** tab in the left sidebar, makes sure the **Chatbot** toggle is on, expands the **Chatbot** section and scrolls to **Bot Credentials**. Two JIDs are listed there: **Bot JID (Development)** for testing and **Bot JID (Production)** for live apps. The format looks like this:

```
v1abc123xyz@xmpp.zoom.us
```

He is still testing, so he copies the Development one.